A dental-supply wholesaler never uses GitHub, so its developer is puzzled when attaching a repository to a session returns a `400` insisting that the URL must be on `github.com`. The company's Git host was added to the server weeks ago, and other repositories load normally.

The wording is misleading. A self-hosted Claude Managed Agents server gives this `400` for any repository URL whose host is missing from `git.allowed_hostnames`, the list of Git hosts that a session's repositories can be on. The message names `github.com` even when the list holds other hosts.

The fix is to compare the failing URL's host with the list. Hostnames match exactly and an entry doesn't cover its subdomains, so a repository at `mirror.git.example.com` is rejected when only `git.example.com` is listed. Adding the missing host and restarting the servers resolves it; nothing has to move to GitHub.